Why does the terminal tool not switch to Google Cloud when the shell already knows the project? A developer at a pottery-supply shop asks this while drafting glaze descriptions with the `ant` CLI. His only Google-related variable is `GOOGLE_CLOUD_PROJECT`.

On Claude Models on Google Cloud (Anthropic managed), the Anthropic-operated Claude API reached through a Google Cloud project, that variable is a fallback. The project ID is read from `ANTHROPIC_GOOGLE_CLOUD_PROJECT` first and from `GOOGLE_CLOUD_PROJECT` second. Supplying a value and choosing the platform are different jobs, though, and `GOOGLE_CLOUD_PROJECT` alone doesn't make `ant` use this platform.

`ant` (1.43.0 or later) selects it once the project, workspace ID or location is set through the platform's own variable or flag. Setting the workspace ID does it:

```bash
export ANTHROPIC_GOOGLE_CLOUD_WORKSPACE_ID="wrkspc_..."
ant auth status
```

`ANTHROPIC_GOOGLE_CLOUD_PROJECT`, `ANTHROPIC_GOOGLE_CLOUD_LOCATION`, `--google-cloud-project` or `--google-cloud-workspace-id` would also select the platform.